**Q: Benchmarks from the vendor are one thing. Has any customer compared Claude's dynamic filtering against other models?**

A: Quora has. It runs Poe, one of the largest multi-model AI platforms, which gives millions of users access to over 200 models through a single interface. In Anthropic's February 17, 2026 announcement, Gareth Jones, Product and Research Lead at Quora, said that Claude Opus 4.6 with dynamic filtering "achieved the highest accuracy on our internal evals when tested against other frontier models." That is Quora's finding on its own internal evaluations. Dynamic filtering is the web search feature in which Claude writes and executes code to filter results before they reach the context window.